When an application alters a thinking block from a Claude API response and sends it in the next request, the mismatch can trigger an HTTP 400 of type `invalid_request_error`. The wording to look for is "`thinking` or `redacted_thinking` blocks in the latest assistant message cannot be modified. These blocks must remain as they were in the original response." To locate the block at fault, read the start of the message, which gives its position in a form such as `messages.1.content.0`.